Midway through rewriting a COBOL system, a cautious team lead notices that the side panel suggests a next step and worries that one stray click could launch a long run of agents. In the Code Modernization plugin for Claude Code, that click starts nothing. The plugin's live progress pane, which is early access, shows the suggested command under **Next**, and its **put in prompt** button only copies that command into the prompt box. The pane never runs a command by itself; a person presses Enter. The lead can click the button, read the command as it sits in the prompt, and decide whether to send it. This matters because some of the plugin's steps start many agents at once and bring real usage on a large system.